A bare list of company names does not count as analysis in a tear sheet made with the S&P Global plugin's tear-sheet skill. What the skill asks for is reasoning that links data points into a narrative. It applies this demand to Business Overview paragraphs, Conversation Starters, Integration Considerations and Strategic Fit Analysis, which it calls synthesis sections and treats as the source of a tear sheet's value. The demand is Content Quality Rule 13 in the anthropics/financial-services repository.